Sanjay, a solutions architect, leaves Claude Code in auto mode while it documents a system. He notices two things that are handled more carefully than before: a link to a public diagram-drawing site is not approved automatically, and a cleanup script triggers a warning about deleting files.

Both trace to Claude Code 2.1.261. Auto mode now treats a link that packs content into a public diagram renderer's URL as an upload to that site. Such a link is no longer auto-approved unless the user asked for it, and Sanjay had not asked.

The release also extended the dangerous-`rm` safety prompt. It now catches `rm -rf` on positional parameters, and `rm -rf` inside double-quoted `sh -c` scripts. Sanjay's cleanup step wrapped its deletion in a double-quoted `sh -c` script, so the prompt caught it.